**Q: Our routing standards are in pieces per hour. My understanding is that Claude for Manufacturing's custom-connector skill converts those to time per piece but keeps our original figure too. Correct?**

Correct. The skill treats pieces per hour as a stated transform to time per piece, with the original value kept beside the converted one. Rate-based routing standards are one of four items the skill names for review during field mapping, to be neither dropped nor forced into a column. The other three are cost elements such as material burden, lower-level assembly costs rolled into a parent, and units.